**Why a developer sees a variable name in Claude Code's security approval dialog**

A developer signed in to a Claude apps gateway may be asked to approve a named environment variable. That prompt comes from the `env` block of the gateway's managed policy, whose settings arrive over the network. Not every delivered variable triggers it: numeric limits and model selection settings are among those Claude Code takes without asking. Three kinds always need consent when their value is non-empty: proxy variables, base-URL variables, and `OTEL_EXPORTER_OTLP_ENDPOINT`. Other `env` entries can also require it, and the dialog identifies each one that does.